**Something sits between the agents and the network**

At a mining-equipment maker, traffic for a parts-lookup agent passes through a firewall that allows only listed URL paths. The network team also wants to swap the proxy the same weekend that self-hosted Claude Managed Agents moves from 0.16.0 to 0.20.0.

Upgrades from 0.16.0 or earlier carry a requirement for any deployment with a proxy, a firewall with path rules, or a model gateway. The operator must follow the upgrade's steps for proxies, firewalls, and model gateways, and must do so before upgrading or changing a proxy.

Skipping them risks more than downtime: requests can fail, and sessions can lose files. Because the requirement covers proxy changes too, the network team's swap waits until those steps are complete, and so does the upgrade.